Part 3 of the cold-start interview in Anthropic's legal-clinic plugin deals with supervision style, and the skill labels it "the key design question." The professor picks one of three models: a formal review queue, configurable flags with informal review, or lighter-touch. That choice feeds `/supervisor-review-queue` and the logic that triggers flags across `/draft`, `/client-letter` and `/status`. It is not permanent, since the professor can change it later by editing CLAUDE.md, the file where the setup writes the clinic's context.